**Starting point for monitoring Claude Platform activity in a security tool**

A conversation with the Anthropic sales team is the first move for a Claude Platform customer that wants its activity feed events in a security platform. Claude Enterprise organizations take a different path, through the Organization settings > API page. Both paths lead to a Claude Compliance API integration, so the right one depends on which product the customer uses.